**Worked example: a run of sales tasks with Claude and the Pipedrive connector**

The official Pipedrive connector links Claude to the Pipedrive CRM (customer relationship management system). Five example prompts come with its Claude marketplace listing, and placed in sequence they illustrate the key features it names.

*Review the pipeline.* "Show me all open deals over €10,000 that haven't been updated in the last two weeks." This draws on finding deals and reviewing pipeline progress.

*Prepare for a call.* "Find all contacts at Acme and show me our recent interactions." Here the features are finding contacts and customer information and reviewing customer interactions.

*Record the meeting.* "Create a follow up activity for next Monday and add today's meeting notes to the deal." Adding notes and scheduling follow-ups is a listed feature of its own.

*Advance the deal.* "Move the Acme deal to the Proposal Sent stage and schedule a follow up for Friday." The request keeps a deal up to date.

*Add a person.* "Create a new contact for Sarah Lee at TechCorp and link it to the existing organisation." A record is created through natural language.

The remaining features extend the same pattern to finding organisations and activities, reviewing recent activities, and keeping contacts and organisations current.

The listing also names the connector's tools, the operations it offers to Claude. Four of them search: `searchDeals`, `searchLeads`, `searchOrganization` and `searchPersons`. Seven create or change records: `addActivity`, `addDeal`, `addNote`, `addOrganization`, `addPerson`, `convertLeadToDeal` and `updateActivity`. None of the five prompts involves a lead, but three tools deal with leads: `searchLeads`, `convertLeadToDeal` and `getLeadConversionStatus`.